In a hot air balloon operator's booking chat, the weather function was registered with the description "helper 2". Passengers ask about conditions at the launch field, and the developer cannot see why the function is not being picked. He is about to add routing rules of his own.

The description is the first thing to fix. With tool use on the Claude API, Claude determines when to call a tool from two inputs: the user's request and the tool's description. A placeholder tells it nothing about what the function does. Anthropic's `get_weather` example states the capability in one plain sentence, shown here as a Python tool definition:

```python
{
    "name": "get_weather",
    "description": "Get the current weather for a given location.",
    "input_schema": {
        "type": "object",
        "properties": {
            "location": {
                "type": "string",
                "description": "City and state, e.g. San Francisco, CA",
            }
        },
        "required": ["location"],
    },
}
```

That wording gives Claude a capability to match against a passenger's weather question.